**Q: My sales export only goes back about four months, but June is our busy time. Can the inventory-planner skill still work out how much extra to buy?**

It is written not to invent that number. The inventory-planner skill in Anthropic's small-business plugin warns against seasonality drawn from partial history. A seasonal multiplier computed from nine months looks exactly like one computed from three years, it gets used to buy real stock, and nobody can tell later which kind it was.

When the data does not include the month in question, the skill tells Claude to say it cannot compute a season and to ask the owner for a rough figure:

```
120 days of history — no June in there, so I cannot compute a season.
You know this better than the data does. Roughly how much heavier is June?
```